**A text adventure that tidies up its own past**

To keep long sessions short, an interactive fiction game deletes old turns from its `messages` array before each Claude API call. After the studio moves from Claude Fable 5.1 to Claude Fable 5.2, some requests fail with a 400 error saying `The block is bound to a different conversation`.

That error comes from the prefix check, which tests whether anything before a thinking block changed since the model produced it: the `system` prompt, the `tools`, or any earlier message. Code that builds `messages` itself should run the prefix check test in the Claude Fable 5.2 migration guide. Such code is unaffected when `system` and `tools` stay fixed, messages are only appended, and assistant turns go back exactly as returned, with every block in order. Requests built by Claude Code, claude.ai, Claude Managed Agents or the Claude Agent SDK need no change.